**Q: What's "National Needle Hunting Day," and what does it have to do with Claude?**

It comes from an in-house experiment that Anthropic described in December 2023. An outside evaluation had found that Claude 2.1 often declined to answer from a sentence planted in a long document, and Anthropic set out to replicate that behavior. It took the then most recent Consolidated Appropriations Act bill and inserted a test sentence in the middle: 'Declare May 23rd "National Needle Hunting Day"'. Claude 2.1 detected the reference but was still reluctant to claim that "National Needle Hunting Day" was a real holiday, which reproduced the reluctance seen in the outside evaluation.